# How to add seats when a tier fills up in Claude for Government

A full seat tier has consequences for people trying to join a Claude for Government organization. When a full tier leaves someone new from your directory without a seat, that person isn't added to the organization yet. These steps cover raising the seat count and following up.

1. **Identify who can change the count.** Check whether your organization manages its own billing account.
   - If it does, a Primary Owner changes the number of seats using Seats on the Billing page.
   - If it does not, ask a tenant administrator to change how many seats the organization holds.

2. **Expect current seat holders to stay where they are.** A change to a tier's **Limit**, meaning its allocated number of seats, does not move anyone who already has a seat. The same holds for a change to a tier's **Sort order**. Take more care if you also plan to map directory groups to tiers, because mapping can move some existing seat holders.

3. **Review the Unassigned users.** **Unassigned** is the status of an organization member who has no seat. Once the new seats exist, those who belong to a directory group mapped to a tier are seated automatically.

4. **Choose tiers for the remainder.** **Unassigned** users outside any mapped group do not pick up the new seats on their own. An organization owner chooses a tier for each of them, or a tenant administrator does so from the organization's admin view.